An escape-room hint bot written in TypeScript never hands control back to the page. Its loop pushes a style reminder on every pass, including the pass where Claude has already finished answering.

The Claude SDK tool runner (beta) exits when a message has no tool calls and your code left the history alone. Changing state on every iteration can remove that exit. Two habits prevent it. Modify state only conditionally, so a turn without tool calls passes through untouched. Then cap the loop when you create the runner:

```typescript
const runner = client.beta.messages.toolRunner({
  model: "claude-opus-5-6",
  max_tokens: 1024,
  max_iterations: 10,
  tools: [getHintTool],
  messages: [{ role: "user", content: "We're stuck on the lock." }]
});
```

`getHintTool` is the bot's own tool. The cap is spelled `max_iterations` in Python and TypeScript, `maxIterations` in C# and PHP, `.maxIterations()` in Java, and `MaxIterations` in Go.